**`OTEL_LOG_RAW_API_BODIES` in Claude Code**

`OTEL_LOG_RAW_API_BODIES`, disabled by default, makes Claude Code emit the full Anthropic Messages API request and response JSON as `api_request_body` and `api_response_body` OpenTelemetry log events. The value `1` puts bodies inline, truncated at the content limit (60 KB by default). The value `file:<dir>` writes untruncated bodies to disk and places a `body_ref` pointer in the event. Bodies can include the entire conversation history. Enabling the variable implies consent to everything `OTEL_LOG_USER_PROMPTS`, `OTEL_LOG_TOOL_DETAILS` and `OTEL_LOG_TOOL_CONTENT` would reveal.

```bash
export OTEL_LOG_RAW_API_BODIES=1
```